A square icon containing `< >` in the navigation of the Claude mobile app marks the way to your Claude Code sessions. That icon is the **Code** tab, as it appears when the iOS or Android app displays its tabs as icons only. If your goal is a fresh session and not an existing one, visit claude.ai/code/new on the phone, and the Claude app begins a new Code session.